**Checklist for turning on HIPAA readiness in the Console, Anthropic managed Google Cloud?**

Claude Models on Google Cloud (Anthropic managed) sets three requirements for enabling HIPAA readiness in the Claude Console:

- **Pricing:** your organization has active negotiated pricing with Anthropic.
- **No ZDR:** the organization has no zero data retention arrangement. If it has one, you need a separate organization in another Google Cloud project, also with negotiated pricing.
- **Role:** you open the Claude Console with `roles/claude.admin`.

Treat the decision as one-way. After HIPAA readiness is enabled for the organization, the configuration is permanent, and not even an administrator can disable it. If you don't meet the requirements, contact your Anthropic account representative or the Anthropic sales team.